`--force`, `--prune` and `--upgrade` each switch off a default of `ant apply`, the `ant` CLI command that syncs Claude API resources with files. `--force` applies even where a resource was changed, archived or deleted outside the files; check for other people's changes first, since it overwrites them. `--prune` removes resources still in the lockfile that no file declares, archiving them, or deleting them for skills. `--upgrade` re-resolves skills referenced by GitHub URL, which otherwise stay pinned to the lockfile's commit.